The operations lead at a video-captioning service wants a status screen that shows agent jobs and their statistics. Her first draft reused the workers' credentials, which meant that the screen could also pick up or stop jobs.

A narrower grant exists on Claude Platform on AWS. Looking at the work of a Claude Managed Agents environment needs only the AWS IAM action `GetEnvironment`, which authorizes three work routes:

```text
GET /v1/environments/{id}/work
GET /v1/environments/{id}/work/{work_id}
GET /v1/environments/{id}/work/stats
```

She gives the screen its own principal with `aws-external-anthropic:GetEnvironment`, enough to list work, open a single item and read the stats. Polling at `GET /v1/environments/{id}/work/poll` and the stop route both require a different action, `ProcessEnvironmentWork`, so the screen's principal cannot call either one.